**Decision Guide: Shaping Work for Claude Code**

Claude Code is Anthropic's agentic coding tool, which means that it understands a codebase, edits files, runs commands and handles multi-step tasks. The choices below follow Anthropic's article "How to scale agentic coding across your engineering organization."

**If the request has one goal and many details,** state the goal first. Anthropic's example opens with "Build a REST API for user management" and gives the specific endpoints and requirements afterward, an order that it says works better than mixing goal and detail together.

**If the work is complex and has several parts,** send the parts as sequential prompts and keep each command to one clear objective. In Anthropic's example, "Create the database schema" comes first, "implement product catalog API" comes second, and "add shopping cart functionality" comes third.

**If a step depends on something built earlier,** refer to that work explicitly. Anthropic's model wording is "Using the authentication middleware from earlier, now add role-based permissions."

**If the question is how long the tool can keep working,** the answer varies. Anthropic says that agentic coding tools like Claude Code can work for extended periods while maintaining context and building on previous work, and that the duration depends on task complexity and project requirements. As evidence, Anthropic points to an autonomous refactoring session at Rakuten that ran for seven hours, which it presents as a demonstration of sustained technical work without human intervention.